`/approved-tools` is a slash command that was added to Claude Code in version 0.2.26 on April 2, 2025, for managing tool permissions. The same version introduced a word-level diff display, which showed code changes at the level of individual words to improve code readability.

```
/approved-tools
```